**Running a test suite without holding a terminal open**

Wen, a backend developer, keeps a spare terminal tab open only so that `pytest` can run while she works elsewhere. She has no question for Claude at that moment. She just wants the command running out of her way.

Claude Code can run a plain shell command as a background job instead of a Claude session. On its own, `claude --bg` sends a Claude conversation to the background. Adding `--exec` makes it run a command in its place:

```bash
claude --bg --exec 'pytest -x'
```

No model is invoked for this job. It appears as a row in agent view, the research-preview screen opened with `claude agents` that lists background work. Wen should read the result promptly, because the row and its output are cleaned up about five minutes after the command exits.